A contractor inherits a property-management chatbot whose prompts are assembled across several helper functions. The client asks him to stop Claude from reprocessing the same building handbook on every message, and he needs a method for working through unfamiliar code.

Prompt caching in the Claude API is the feature to add. Since it matches on the exact prompt prefix, the work proceeds in five steps:

1. Trace where `system`, `tools` and `messages` are constructed, and identify every input that flows into them.
2. Classify each input by stability: never changing, per-session, per-turn or per-request.
3. Check that the rendered order matches the stability order, with stable content first.
4. Place `cache_control` breakpoints, the markers that end a cacheable prefix, at the stability boundaries.
5. Audit for silent invalidators, meaning inputs such as a timestamp that quietly change the prefix.